An operations channel for Claude Managed Agents might want two quite different notices: that the outcome grader got through another iteration on a session, and that a vault's MCP OAuth credential could not be refreshed. Each has a webhook type. The grader's per-iteration notice is `session.outcome_evaluation_ended`, which is distinct from the SSE event type `span.outcome_evaluation_end`. The failed refresh is reported as `vault_credential.refresh_failed`. An endpoint gets either one only after subscribing to that type in the Console under Manage -> Webhooks.